The `response` attribute of `APIStatusError`, the `request` attribute of `APIConnectionError`, and `.http_response`, `.headers` and `.url` on raw and streaming responses all carry types from `httpx2` in `anthropic` Python SDK 1.x. That package is the maintained fork of `httpx`, and its types have identical attributes, so code that merely reads values from these objects runs unchanged. Edits are needed only where an `isinstance` check or an annotation names an old `httpx` class.

```python
# 0.x
isinstance(err.response, httpx.Response)

# 1.x
isinstance(err.response, httpx2.Response)
```